**Q: I've been using `left_click_drag` in the Claude Messages API browser toolset, but it presses, drags and releases all in one action. Can I control the press and the release separately?**

You can, with a pair of actions. `left_mouse_down` presses and holds the left mouse button at a viewport coordinate, and `left_mouse_up` releases it at a viewport coordinate. Pairing the two performs a custom drag.

The `target` of `left_mouse_down` is a `BrowserCoordinateTarget`, a point given in viewport pixels from the left and top edges. It is not the broader click target type, so an element reference doesn't fit here.

```json
{"target": {"type": "coordinate", "x": 100, "y": 200}}
```

`BrowserLeftMouseDownInput` also accepts an optional `tab_id`.